Your entry format and sign-off rules for a decision log don't need restating each time you use Claude Cowork. A few minutes of conversation is enough to explain them, after which you ask Claude to turn the work done in the task so far into a skill with a name of your choosing. Look the result over, and save it yourself in case Claude has not. In the thread-to-decision workflow, this custom skill is called /decision-log.